**Pasting the exact outcome into a review**

Match recaps for an amateur football league come from a summarizing agent on Claude Managed Agents, defined in two repository files. The lead reviewer asks to see every field the sync would touch before she approves an edit, and the live agent has to stay as it is on match day.

The Anthropic CLI covers this with a dry run of `ant apply`, the command that syncs resource files to the Claude API (it needs `ant` 2.18.0 or later):

```sh
ant apply --dry-run -v agents/summarizer.md environments/cloud.yaml
```

This prints the plan with every field and changes nothing, so the output can go straight into the pull request. The plan also covers whatever `claude-lock.json`, the file of recorded resource IDs, already tracks. Read it for entries beyond the two files named.